**Q: I've set up plenty of MCP servers before. I assume the Stripe option in Claude Tag is another one of those, or maybe the same thing as my own claude.ai connector?**

A: It's neither. The Claude Tag Stripe connector calls Stripe's HTTP API. It isn't an MCP (Model Context Protocol) server, and it isn't a member's personal claude.ai connector. The setup reflects that: an admin enters a Stripe key that serves as Claude's own credential, and the **Allowed websites** field is preset to `api.stripe.com`. To let Claude know how to call that API, add the Stripe plugin from Anthropic's plugin marketplace on the **Skills and plugins** tab of the Claude Tag admin settings.